The `cold-start-interview` skill in Anthropic's `legal-clinic` plugin (anthropics/claude-for-legal) separates two connector states: one listed in `.mcp.json` is available, and one that actually responds is connected. Claude is to report ✓ only after a simple MCP tool call, such as a list or search, succeeds, and never from configuration alone. An untestable connector gets ⚪ with a one-line how-to. The report form is:

```
- ✓ [Integration] — connected (tested)
- ⚪ [Integration] — configured but not verified. Open your MCP settings to confirm.
- ✗ [Integration] — not found. [Feature] will fall back to [manual alternative]. [How to connect.]
```